**Additional flags in portfolio-rebalance-review drift analysis**

The drift analysis in the portfolio-rebalance-review skill of Anthropic's Claude for Financial Advisors plugin raises three flags besides band breaches. It flags cash drag, style drift within an asset class, and concentrated single positions that exceed 10% of the household. The skill attaches a wording rule to the last one: Claude must describe the 10% figure as this review's own flag and never present it as a standard or usual threshold.